**A ceiling that missed some agent usage**

A small e-commerce shop runs product-description agents on Claude Managed Agents, all inside the Default Workspace on Claude Platform. The owner set a spending ceiling on that workspace and assumes it covers everything the agents do.

A workspace spend limit is the final backstop on a whole workspace, but it has a gap here. On the Default Workspace it can miss some usage, such as Managed Agents sessions. The organization's spend limit covers that usage.

The shop should therefore rely on the organization's spend limit for its Managed Agents sessions instead of trusting the Default Workspace limit alone. It can also give sessions a Managed Agents session budget, a hard dollar stop whose amount is in cents, so "500" means $5.

These controls cap the damage from overspending. They do not reduce what each product description costs, which takes other levers such as prompt caching.